Fearing that the record disappears when a run ends, a karaoke-bar chain's developer copies each conversation of a song-request agent into a text file within seconds of completion.

The rush is unnecessary. The agent runs on Claude Managed Agents and calls its MCP server with a workload authorization grant (beta, by request), meaning under its own identity. Sessions are stateful resources, and their transcripts persist until you delete them. Removal is up to you.

The data-handling terms for the feature are these:

- **Zero data retention (ZDR):** not eligible, except for self-hosted Managed Agents under Legacy ZDR.
- **HIPAA:** not eligible, which applies to all Managed Agents sub-features.

The terms cover three endpoints: `/v1/agents`, `/v1/sessions` and `/v1/environments`. Having no stored secret for the MCP server doesn't change any of them.